Unit tests for a language-school tutoring platform need a realistic sample of the notification that arrives when a school's approval may have moved.

For Enterprise Frontier Safeguards (EFS) on Claude Platform, that notification is the `user_profile.program_status_updated` webhook event. An example payload:

```json
{
  "type": "event",
  "id": "whe_8c1d3e7a2f9b4d6e0a5c7f1b3d9e2a4c",
  "created_at": "2026-11-20T17:02:41Z",
  "data": {
    "type": "user_profile.program_status_updated",
    "user_profile_id": "uprof_011CZkZCu8hGbp5mYRQgUmz9",
    "id": "uprof_011CZkZCu8hGbp5mYRQgUmz9",
    "organization_id": "org_011CZkZBj9RsYd3wNcHvKq6t"
  }
}
```

Tests should assert the event name against `data.type`, since the outer `type` holds only `"event"`. The payload also has two `id` fields: the top-level one starts with `whe_`, while `data.id` in this example repeats the `uprof_` value of `data.user_profile_id`, which names the customer's user profile. No status appears in the payload, so the fixture shouldn't include one.